**Q: Does the Claude API have anything like a self-destructing system instruction? I want to say "run the tests before you answer" once and have it stop applying.**

Yes. A `role: "system"` message with `"clear_at": "next_user_message"` is turn-scoped: it applies to one turn and is cleared when the next user message arrives.

```json
{"role": "system", "clear_at": "next_user_message", "content": "Run the tests before you answer."}
```

The field is a beta feature and requires `mid-conversation-system-clear-at-2026-08-21`. A cleared message stops rendering but stays in your `messages` array, which matters on models with preserved thinking, where each thinking block is checked against the messages before it. One model-specific warning applies: on Sonnet 5.5, a per-turn reminder should not be sent after every tool result, whether it takes this form or any other.